An engineer at a children's learning startup has been asked to add a talking tutor that discusses stories with young readers. He assumes the hard part is picking a capable model, and he looks for an account of what another company found difficult.

Anthropic's case study on Amira Learning, maker of the AI reading tutor Amira, names the difficulty it faced when adding comprehension tutoring. The challenge was to create AI that could engage students in sophisticated educational conversations about texts while maintaining strict safety standards for young learners. Meeting both demands required intersecting cutting-edge technology with deep pedagogical expertise, that is, knowledge of how to teach. Amira's eventual design has the tutor select, after each student turn, from a curated set of responses that were pre-generated and carefully reviewed offline using Claude.